Grace, an executive assistant, asks Claude for Outlook to forward a restaurant confirmation to her director. Claude can't, although the message holds only text and a logo in the signature. Later it skips a PDF attached to an email it otherwise reads.

Her company has turned on sensitivity label blocking, an Enterprise plan feature that keeps Claude away from content with chosen Microsoft Purview sensitivity labels. While the organization blocks at least one label, Claude for Outlook cannot forward an email that has any attachment, including inline images. The logo counts.

Under the same condition, Claude does not read an attached PDF, or an Office file in a current format, that has a blocked label or a label Claude cannot read. Other attachments, such as images, text files, and archives, have no label check of their own, and older `.doc`, `.xls`, and `.ppt` attachments on an unblocked email are not checked.